Anthropic's AI Fluency Index, released in February 2026, reported relationships between fluency behaviors in Claude.ai conversations that are correlational only. The report did not establish whether one behavior causes another. It left open the possibility that two linked behaviors both reflect some common underlying factor, and it gave task complexity and user preferences as examples of such factors.